Priya maintains an internal support dashboard written in Go. When a colleague clicks a saved agent note, her code downloads the whole Bedrock collection and loops through it to find the entry whose ID matches. She would prefer to ask for that single entry.

The Anthropic Go SDK has a beta method for fetching one memory (an entry in a Bedrock memory store): `client.Beta.Bedrock.MemoryStores.Memories.Get`. The string after the context is the ID of the memory, not of the store.

```go
// params is an anthropic.BetaBedrockMemoryStoreMemoryGetParams
memory, err := client.Beta.Bedrock.MemoryStores.Memories.Get(ctx, memoryID, params)
```

Behind it is the request `GET /v1/memory_stores/{memory_store_id}/memories/{memory_id}`. The result is `(*anthropic.BetaManagedAgentsMemory, error)`, one memory or an error, which lets Priya drop the loop from her click handler.